Linking the two identities of a Google Kubernetes Engine (GKE) workload, its Kubernetes service account and its Google service account, takes two steps when the goal is Claude API Workload Identity Federation with Google-signed tokens. First, enable GKE Workload Identity on the cluster. Second, write the Google account's address into the Kubernetes object under `metadata.annotations`, using the key `iam.gke.io/gcp-service-account`:

```yaml
apiVersion: v1
kind: ServiceAccount
metadata:
  name: inference-worker
  namespace: prod
  annotations:
    iam.gke.io/gcp-service-account: inference-worker@my-project.iam.gserviceaccount.com
```